Swapping a run of older messages for a brief summary while resending the recent turns unchanged edits the history ahead of those turns' `thinking` blocks, and the Claude API's preserved-thinking prefix check detects it. Developers can adopt on-demand compaction if they use the `compact-2026-09-04` beta, switch to simple compaction so that nothing older than the summary is replayed, or let the recent turns' thinking go through a strip or `drop_block`. The `prefix_diff.py` diff script prints `messages[i..j] replaced by 1 message(s)` for this edit, whose kind is `blocks_replaced` and whose pattern is `compaction_summary`.